Two teammates on a pharmacy-inventory dashboard disagree about what a lookup command prints. One ran it by hand and got a browsable screen. The other piped it into a script and got JSON text.

Both saw the normal behavior of Claude Platform's `ant` CLI. For list and retrieve commands, the default depends on the destination. A terminal gets the interactive explorer, a fold-and-search interface for browsing responses, while a pipe gets indented JSON. Commands that create or modify resources follow a different default, `auto`, which prints indented JSON.

To get the same result on both machines, they can name a format, because `--format` overrides either default:

```bash
ant models retrieve --model-id claude-opus-5-6 --format yaml
```

The output then begins with the lines `type: model` and `id: claude-opus-5-6`.